`user.tool_confirmation` is a user event in Claude Managed Agents (beta) that either approves or denies a tool call. It comes into play when a permission policy requires confirmation of the call. The event covers three kinds of call: those to agent tools, those to MCP server tools, and those to your custom tools.